A `WithRawResponse` call in the Anthropic C# SDK returns an object with three properties for inspecting the HTTP exchange with the Claude API. `StatusCode` holds the HTTP status. `Headers` holds the response headers. `RawMessage` gives the raw `HttpResponseMessage`. With an `AnthropicClient` and a `MessageCreateParams` already built, they are read as follows:

```csharp
var response = await client.WithRawResponse.Messages.Create(parameters);
var statusCode = response.StatusCode;
var headers = response.Headers;
var rawMessage = response.RawMessage;
```